`AnthropicBackend.getBaseUrl()` is removed from the Claude Java SDK in the release that uses Claude API version `2026-10-21`. Code that called it should call `baseUrl()` on the same `AnthropicBackend` object. The returned value is the same as before, so the migration amounts to changing the method name at each call site.

```java
// backend is an AnthropicBackend
// Before
backend.getBaseUrl();

// After
backend.baseUrl();
```